WorkOS AuthKit accepts ID-JAGs (Identity Assertion JWT Authorization Grants) for MCP Enterprise-Managed Authorization, in early access. An ID-JAG is the token an MCP client gets from the enterprise identity provider and exchanges for an access token. WorkOS enables Cross App Access per environment on request, and once that is done the server needs no code changes. One exception applies: the feature is not supported with Standalone MCP Auth.